**Rebuilding `messages` for each request after an effort change**

Code that reconstructs a Claude conversation before every call has to treat an effort change as a permanent part of the history. The empty `system` message carrying `output_config.effort` is first added behind all previously sent content, and each subsequent request repeats it at that position. If a neighboring `system` message contains text, the placement rules for mid-conversation system messages bind both of them. These are the placement requirements of per-message effort, a beta feature of the Claude API on select models.